Old exams from a professor's other courses are only partly useful for forecasting a law student's upcoming exam. Some habits travel with the professor, such as the style of questions and the balance of policy against doctrine, while anything tied to a particular subject stays behind. That is the guidance given by exam-forecast, the skill in the law-student plugin of Anthropic's claude-for-legal repository, for samples that span different courses.